# Code review: a service upgrading to Anthropic C# SDK 13.25.0

The pull request raises the SDK from a version older than 13.21.0. It contains this code, where `scanReason` is a string holding a plugin's `content_scan.reason` and `root` is a webhook event parsed with `System.Text.Json`:

```csharp
bool exposed = scanReason == "credential-exposure";
var resourceId = root.GetProperty("data").GetProperty("id").GetString();
```

**Comment 1, blocking.** The first line will evaluate to false, and nothing will report it. In 13.21.0 (2026-12-14), `content_scan.reason` turned into an enum and its values moved from kebab-case to snake_case. The value to match is `credential_exposure`.

**Comment 2.** The second line depends on `data.id`, which 13.21.0 deprecated when it added named IDs such as `session_id` to webhook event data. For a session, read:

```csharp
var sessionId = root.GetProperty("data").GetProperty("session_id").GetString();
```

Delete responses went the same way. That release gave them fields like `skill_id`, `message_batch_id` and `telemetry_destination_id` and deprecated `id`. Claude Tag delete responses followed in 13.23.0 (2026-12-18), and further delete responses in 13.24.0 (2026-12-21).

**Comment 3.** The service also calls MCP (Model Context Protocol) tools and treats all of their output as text. Images in MCP tool results arrived in 13.23.0, with `mcp-client-2026-11-21` superseding earlier MCP beta headers. In the beta types each `mcp_tool_result` content item is either text or an image, so please branch on the item's type.

**Comment 4.** Refusal logging on beta messages has to pick the refusal first, because 13.25.0 (2026-12-22) made `StopDetails` a union of several types:

```csharp
var category = message.StopDetails?.TryPickRefusal(out var refusal) == true ? refusal.Category : null;
```